**Can a single Claude prompt both limit a launch announcement to our own materials and check the draft afterward, or is that two requests?**

One prompt can hold both safeguards:

```text
Draft a press release for our new cybersecurity product, AcmeSecurity Pro, using only information from these product briefs and market reports.
<documents>
{{DOCUMENTS}}
</documents>

After drafting, review each claim in your press release. For each claim, find a direct quote from the documents that supports it. If you can't find a supporting quote for a claim, remove that claim from the press release and mark where it was removed with empty [] brackets.
```

The opening sentence restricts what Claude may draw on. The closing paragraph makes it review every claim for a direct supporting quote and delete those that have none, leaving empty [] brackets at each removal. Factual errors become less likely but remain possible, so verify critical statements before publishing.